A game studio's story engine rewrites the system prompt on every turn to reflect the current scene, then resends the conversation to Claude Fable 5.1. The studio's account was created in September 2026, and the second turn fails with a 400 error.

Claude Fable 5.1 thinking blocks, which carry the model's reasoning, get checked on replay: the API verifies that nothing before the block has changed. If `system`, `tools`, or an earlier message differs, replaying the block returns a 400 error for accounts that are new on or after August 31, 2026. On Amazon Bedrock and Claude Models on Google Cloud (Google managed), the cutoff goes by first use of any Claude model there.

The engine should leave `system`, `tools`, and earlier messages untouched. For scene notes, turn-scoped system messages (beta header `mid-conversation-system-clear-at-2026-08-21`) apply to one turn without invalidating later thinking blocks.